MCP tool names are case-sensitive, according to Anthropic's "The Complete Guide to Building Skills for Claude." For that reason, when a skill loads but its MCP calls fail, the guide advises verifying that the skill references the correct tool names and checking them against the MCP server's documentation. This is the fourth item on its checklist for MCP connection issues, after connection status, authentication and a direct test of the MCP.